Diego, a freelance web developer, connects Claude Code straight to the Anthropic API with no gateway in between. His auto mode sessions run for hours, and he has a sticky note reminding him to shorten the conversation by hand whenever actions start being denied as too long to check.

His installed version matters here. Auto mode has the server review Claude's actions, and a conversation can outgrow that check. Before v2.1.302, on a direct connection to the Anthropic API, Claude Code didn't compact a conversation that had become too long for the server's check. If Diego runs an earlier release, that accounts for his habit.

Manual compaction still has a place. Whenever a denial names `(the conversation is too long for the check)`, he runs `/compact` at the Claude Code prompt, and he turns auto-compact back on if he disabled it.